**`session.status_idle` decides whether the loop ends**

`session.status_idle` events name a stop reason, and the Python async tools tutorial program for Claude Managed Agents (beta) branches on it:

```python
case "session.status_idle":
    # At requires_action, a call waits on you, so keep reading
    if event.stop_reason.type != "requires_action":
        print(f"Session idle: {event.stop_reason.type}")
        break
```

Any reason other than `requires_action` is printed as the last line, so that line won't always say `end_turn`. At `requires_action` the program continues to read, because a turn isn't over while a call waits on the client.